After blocking an old file server with all seven verbs typed out, a film post-production house's systems engineer assumed Claude could send nothing to it. A colleague then asked about `PROPFIND`, which isn't on the list.

In the Claude Tag API (beta, Claude Enterprise organizations only), such a rule is a block entry among a Bundle's domain entries. Its `methods` field accepts `GET`, `HEAD`, `POST`, `PUT`, `PATCH`, `DELETE` and `OPTIONS`, and the entry blocks only what it lists. Naming all seven therefore leaves `PROPFIND` and any other unlisted method unblocked by that entry.

To cover every method, set `methods` to `null`:

```json
{
  "match": {"hosts": ["files.example.com"], "methods": null},
  "action": {"type": "block"}
}
```

Leaving `methods` out when adding a block entry gives the same coverage, because the default for a block entry is every method.